**Q: Which court does the jurisdiction clause name in a counter-notice drafted by Anthropic's ip-legal takedown skill?**

In its list of §512(g)(3) elements, the claude-for-legal ip-legal takedown skill says the subscriber, whose content was removed, must consent to the jurisdiction of the federal district court for the district where the subscriber's address is located. A subscriber outside the US consents to any district in which the service provider may be found. The subscriber must also accept service of process from the person who provided the notification, or from that person's agent. The skill's separate pre-delivery warning words this differently, referring to suit in the claimant's district, and it requires attorney review before sending.